`jwks.keys` on an `inline` Kubernetes federation issuer holds the cluster's keys for Claude API Workload Identity Federation (WIF). Fetch them from inside the cluster:

```bash
kubectl get --raw /openid/v1/jwks
```

Copy just the contents of the returned `keys` array and drop the surrounding `{"keys": [...]}` wrapper. Keeping the field current is your job. If the cluster rotates its service account signing key, which is rare and typically happens only during cluster upgrades, token exchanges fail with a signature error until you push the new JWKS.